**Q: I haven't connected GitHub, Jira or anything else. Is Anthropic's knowledge-work engineering plugin useless until I do?**

Not at all. Every command and every skill in the engineering plugin from anthropics/knowledge-work-plugins works standalone, with no integrations in place. In that mode the user supplies the context by pasting code, describing the system or uploading files. MCP connectors, which link the plugin to tools such as source control, a project tracker or monitoring, are an optional addition, and Anthropic describes the plugin as "supercharged" once they are added. For instance, code review works from a pasted diff, and a source control connector lets it pull PRs automatically.